Transcripts of local sessions in the Compliance API (Claude Enterprise) show two things: what Claude was asked to do and what it returned. They are not a log of events on the user's machine. File and network activity can be seen only where it passes through a tool call or tool result in the conversation. Activity that never reaches the Claude API, such as a local file the session did not send, goes uncaptured.